# Following three files through an EFS bucket's lifecycle

The Amazon S3 bucket that the Enterprise Frontier Safeguards (EFS) CloudFormation template creates has versioning enabled. An expired file therefore becomes a noncurrent version first, and that older version is removed on its own schedule. The timelines below assume the template's defaults.

**A transcript** under `transcripts/` expires after `TranscriptsExpiryDays`, which is 28 by default and accepts 1 to 28. Leave the default alone unless Anthropic supplies another number. The noncurrent version expires 3 days afterwards. Actual removal can come later, since S3 rounds each step up to the next midnight UTC and clears expired objects in the background.

**A review case** follows `ReviewExpiryDays`, which covers every object whose name begins with `review-`. The default is 2555 days, roughly 7 years, within a range of 1 to 9999, and the count starts when the file is written or replaced. The case expires whether or not its review has finished, so the value should exceed the time to respond to a case by at least 8 days. Once expired, replaced or deleted, the case stays noncurrent for another `ReviewExpiryDays`, which keeps earlier versions readable. Immediate removal requires deleting all its versions. A lowered number also reaches existing files, and can expire them and remove earlier versions.

**A review summary** takes the shorter of the two settings, 28 days by default, and stays noncurrent for at most 3 days.

Fixed rules cover the remaining contents. Noncurrent versions under `slab/`, `media/`, `safeguards-data/slab/` and `safeguards-data/media/` expire after 3 days, incomplete multipart uploads are aborted after 7 days, and the daily Parquet inventory reports expire after 14 days. Default encryption for the bucket is `aws:kms`, using a symmetric key with rotation enabled. Ownership is `BucketOwnerEnforced`, and all public access is blocked.